**Permission is half of the answer for a custom tool**

An approval handler that posts `allow` and then moves on leaves work undone when the paused call belongs to a custom tool. In the Claude Managed Agents beta (`anthropic-beta: managed-agents-2026-04-01`), an `agent.custom_tool_use` event with `"evaluated_permission": "ask"` waits for a `user.tool_confirmation`, but a `result` of `allow` executes nothing. Running the tool, for instance a `run_linter` tool that lints a file, remains the client's job. Once it has the output, the client posts a second event to `/v1/sessions/$SESSION_ID/events`, of type `user.custom_tool_result`.